**When Claude Tag direct-message transcripts are deleted**

Claude Tag direct-message transcripts, and the notes Claude keeps for those Slack conversations, are tied to the workspace the member messaged Claude from. Three events delete them: disconnecting that workspace, uninstalling the app from it, and deleting the Claude organization. On Enterprise Grid, an uninstall doesn't always delete the data. Three other actions leave them stored: a member selecting **Disconnect** in Slack, a member's Claude account being deleted on a Team or Enterprise plan, and an Owner turning off direct messages.